An inflow of 340,100 USD and an outflow of 52,000 USD give a `Total USD` of 392,100, since that column simply adds the two fiat values. The inflow and outflow amounts, like the inflow and outflow transaction counts, are read from results of the TRES GraphQL query `accountTxsSummary`. The `Network` value, Tron in this example, is not returned by the API and is inferred from the address format. This is how the "Address details" tab is populated by tres-export-3rd-party-contacts, a skill in the TRES Finance plugin for Claude Code.